`CMA_WORKFLOWS__MAX_LIVE_THREADS` corresponds to `workflows.max_live_threads` on a self-hosted Claude Managed Agents server. It adds up the agents of every dynamic workflow run in one session and allows `128` of them at once by default. A companion key, `workflows.max_live_threads_per_run` (`CMA_WORKFLOWS__MAX_LIVE_THREADS_PER_RUN`), applies the same kind of cap to a single run, with a default of `64`. These agents don't count toward `limits.max_live_subagent_threads`, the limit on a session's subagent threads.